**What values can `reach` have on a plugin?**

In the Claude Enterprise Plugins API, `reach` is `contained`, `privileged`, `remote`, or `null`. A plugin that declares an MCP server or a CLI, for example, reads `remote`, and `null` means unclassified.

On the plugin object, the field describes the served version, the one members are given. A newer version that isn't served must be checked separately: list the plugin's versions when `latest_version_id` differs from `served_version_id`. The stored value for an older version can also understate its reach.

A basic security review flags `remote`. A stricter one flags anything other than `contained`, which also catches `privileged`, `null`, and any value added later.